**Q: I like the careful checking I get from Claude Fable 5 at higher effort, but not the surprise cleanup. Can I keep one and lose the other?**

You can address the cleanup through the prompt instead of lowering effort, the setting that balances intelligence, latency and cost. This instruction prevents unrequested tidying or refactoring by Claude Fable 5 at higher effort:

```text
Don't add features, refactor, or introduce abstractions beyond what the task requires. A bug fix doesn't need surrounding cleanup and a one-shot operation usually doesn't need a helper. Don't design for hypothetical future requirements: do the simplest thing that works well. Avoid premature abstraction and half-finished implementations.
```

The target it sets is the simplest thing that works well. It rules out designing for imagined future needs, abstracting too early and leaving implementations half done.